**Q: We're on Enterprise, so I figure assigning Claude tasks from a phone is already switched on for us like it is for Team. Correct?**

Not quite. Team and Enterprise are treated differently here. Anthropic's Claude product overview page says that assigning tasks from a phone, where Claude keeps working in the cloud even when your laptop is closed, is available automatically on four plans: Pro, Max, Ultra and Team. Enterprise is not among the automatic ones. Enterprise plans can have the feature, but they get it by opting in, so your organization would need to take that step first.